# The Parallelization Workflow for Claude Applications

A workflow pattern is a fixed way of arranging several requests to Claude so that together they complete one job. Parallelization is the pattern for a job that seems straightforward but becomes complex when handled in a single request. It has three steps:

1. **Split** one complex task into multiple specialized sub-tasks.
2. **Run** the sub-tasks in parallel, meaning simultaneously.
3. **Aggregate** their results in a final step.

## Why one request falls short

A developer who sends a complex task to Claude as a single request faces two poor choices. A short, simple prompt might work, but it leaves Claude to carry out a great deal of analysis without proper guidance. The natural fix is to add detailed criteria for every option under consideration, and that produces an enormous prompt, which can confuse Claude because several complex analyses have to be juggled at the same time.

Parallelization avoids both outcomes. Every sub-task carries detailed guidance, but only for its own piece of the problem, so Claude can concentrate on one specific analysis at a time. This benefit is called focused attention.

## Sub-tasks can differ

The branches of a parallelization workflow do not have to be copies of one another. One sub-task may have a specialized prompt, another may be given different tools, and a third may take an approach that suits only its own purpose.

## Effect on timing

Sending several requests does not have to mean a longer wait. Because the sub-tasks run side by side, the total time is often less than it would be if the same analyses ran sequentially, one after another.